**Q: Which log lines tell me that Anthropic took my connect token? I'm running a Claude Enterprise MCP tunnel with Docker Compose.**

Look for `relay authenticated` in the tunnel client's log. This command filters for it and for one message that should be absent:

```bash
docker compose logs tunnel-client | grep -E "relay authenticated|at capacity"
```

In a healthy result, the `relay authenticated` lines list your route names, such as `docs` and `search`, and no `at capacity` line appears. A route is the name that the tunnel's proxy maps to the internal URL of one of your servers.

The check has a limit. It shows that Anthropic accepted the connect token, but only an actual tool call through the tunnel proves that the domain and the certificate are correct.